A video researcher is writing C++ code on Windows that handles raw data from Zoom meetings. She included the renderer header, and the class name she needs appears in it, but the compiler rejects her code:

```
Error: use of undefined type 'YUVRawDataI420'
Error: incomplete type is not allowed
```

The partner-built Zoom plugin for Claude, in the repository anthropics/knowledge-work-plugins, explains this in its Windows build-errors guide. In the Zoom Windows SDK, `rawdata/rawdata_renderer_interface.h` only forward-declares `YUVRawDataI420`. A forward declaration announces that a class exists without giving its contents:

```cpp
class YUVRawDataI420;  // Forward declaration only!
```

The guide says the full class definition is in a different header, `zoom_sdk_raw_data_def.h`. Her file therefore knows the name but has no definition behind it, which is what the two messages describe. The guide's solution is to include `zoom_sdk_raw_data_def.h` in the renderer delegate header.